Filtering threads by status, configuring multiagent setups and working with workflows all came to Managed Agents in the Anthropic TypeScript SDK on 2026-10-09, in version 0.133.0. The configuration of the Managed Agents `web_fetch` tool had changed one release earlier: version 0.132.0, dated 2026-10-07, gave it a new entry named `url_sources`.